Someone hoping to head a Model Context Protocol (MCP) group needs a record of sustained engagement with its scope area, the ability to facilitate across organizational boundaries, and a commitment to running its operations. That person also needs Member status or higher on the MCP Contributor Ladder, the set of org-wide roles made up of Member, Maintainer, Core Maintainer and Lead Maintainer. These conditions apply to anyone serving as a Working Group Lead or Interest Group Facilitator, according to SEP-2149 (created 2025-01-15, Final and kept as a historical record).